Counting how many files of a Claude Managed Agents (beta) session are downloadable requires no hand-written paging in Go. The Anthropic Go SDK supplies an iterator that moves across pages on its own and hands over one file at a time, each with an `ID`, a `Filename` and a `Downloadable` flag. The error check belongs after the loop, through `files.Err()`. That iterator comes from `client.Beta.Files.ListAutoPaging`.

```go
files := client.Beta.Files.ListAutoPaging(ctx, anthropic.BetaFileListParams{
    ScopeID: anthropic.String(session.ID),
    Betas:   []anthropic.AnthropicBeta{anthropic.AnthropicBetaManagedAgents2026_04_01},
})
count := 0
for files.Next() {
    if files.Current().Downloadable {
        count++
    }
}
if err := files.Err(); err != nil {
    panic(err)
}
fmt.Println(count)
```